# Troubleshooting pull request problems in Claude Code Desktop

These entries cover pull requests in the Code tab of the Claude Desktop app. **Merge when ready** is the option that turns on GitHub's auto-merge for a pull request.

**Pull request monitoring isn't working.** Check the GitHub CLI. Monitoring requires `gh` to be both installed and authenticated on your machine.

**Create PR doesn't succeed in an SSH session.** Claude pushes the branch and runs `gh pr create` on the remote machine, so `git` and `gh` need to be set up there before you click **Create PR**. On the remote machine, confirm that pushing works and that the status command reports you are logged in:

```bash
git push
gh auth status
```

**Merge when ready won't turn on.** Two conditions are worth checking:

- The repository may not allow auto-merge. Enable auto-merge in the GitHub repository settings, then turn the option on.
- In an SSH or WSL session, the option is available for pull requests on github.com whose author is your account. For any other pull request, such as one that a teammate authored, turn on auto-merge on GitHub instead.

**The merge type isn't what you expected.** Desktop requests a squash merge in local, SSH, and WSL sessions. It doesn't make that request if squash merging is disallowed in the repository or if the base branch uses a merge queue.